**One CA bundle that overrides git, pip and `requests` settings**

A CA file named in git's `http.sslCAInfo`, in pip's own settings, or on a Python `requests` session stops being used in macOS local Code sessions of Claude Desktop on 3P (third-party inference) once an administrator configures a shared bundle. The bundle must therefore be complete: first what `/etc/ssl/cert.pem` contains, then each private CA certificate needed by `curl`, `git`, `pip`, and `requests`. It belongs under `/Library/Application Support/ClaudeCode/`, where all users can read and only administrators can modify it. Its path is the value of `CURL_CA_BUNDLE` and `GIT_SSL_CAINFO` in Claude Code managed settings.